**Which model subagents, forks and compaction use in Claude Code**

Two rules from the November 20, 2026 release, version 2.1.330, help explain which model does secondary work. First, once a subagent has fallen back to another model, the forks and model-less agents it starts afterward run on that fallback too, and agents started by those use its Bedrock region. Second, `/recap`, compaction, forks and subagents remain on the session's model even when Claude runs a skill that names a model. That second rule concerns the skill's `model` setting and doesn't cover `context: fork` skills.